Three weeks of logs at a plant identification app show no incoming call about a banned user, and the backend developer has rechecked the firewall, the TLS certificate and the route twice.

An empty log is expected here. The app subscribed to two events through organization webhooks, a beta feature of the Claude API in which Anthropic sends events about an organization to a URL that the organization registers. The events were `user_profile.enforcement_action_opened` and `user_profile.enforcement_action_resolved`. Their delivery isn't live, and Anthropic doesn't send either one.

The work so far still counts. Anthropic lets an organization register endpoints for both event types, and the developer can build the handler from the documented event format. To find restricted or banned users in the meantime, the app can list its user profiles with `enforcement_status[]=restricted` and `enforcement_status[]=banned`.